**Stopping a script versus refusing one call**

Partway through JavaScript that Claude wrote in Claude Code's experimental Code Mode, one tool call may ask for permission. To halt the whole script there, press `Esc` or choose **No** and add no comment. Nothing is rolled back: whatever the completed calls changed remains. To turn down only that call while letting the script carry on with the rest, choose **No** and attach a comment. This behavior holds for prompts that carry no label saying they come from a subagent.